**The core MCP authorization framework**

The authorization framework in the core Model Context Protocol (MCP) specification is built on OAuth 2.0. It handles the common case well: a user interactively grants an MCP client permission to access an MCP server, and the client then acts on that user's behalf. Deployments that don't follow this interactive pattern are addressed by separate authorization extensions.